A team building an internal assistant for a logistics company pastes every procedure it owns, from customs paperwork to damage claims, into one enormous system prompt. Each conversation carries all of it, though a typical question touches one procedure.

Agent Skills on Claude Platform address this. A Skill is a directory of instructions and supporting files, and Claude loads it through progressive disclosure, meaning in stages as the need arises. There are three levels. Level 1 is metadata, always loaded at startup. Level 2 is the instructions, loaded when a request triggers the Skill. Level 3+ covers resources and code, loaded as needed.

The team can package customs and claims as separate Skills. A customs question then brings in the customs instructions while the claims instructions stay on the filesystem, so the context window holds only relevant content at any given time.